# Visible and invisible events after enrollment

Once a platform on the Claude API gives an end customer an enrollment link, the rest happens in Anthropic's Verification Portal, where the customer ties their user profile to their own Anthropic organization. The table sorts what the platform can learn afterward.

| Question | Can the platform find out? | How |
|---|---|---|
| Was the user profile linked? | No | There is no notice from Anthropic and no such field on the user profile. |
| Has the customer finished in the portal? | Not from the portal | The portal doesn't return them to your product. |
| Does a program apply to this user profile? | Yes | Retrieve the user profile and read `programs`. |

The first row has a human workaround: the end customer can open **Linked accounts** in the portal and see the linked user profile there. The second is handled in your own interface, which should ask the customer to come back when they're done.

The third row is the one to build on. Look up the program's entry in `programs`. When the entry is an object and its `status` is `active`, the program applies. An object with `pending` or `rejected` doesn't show it applying, and neither does `null`.

Don't use `programs` as a stand-in for the first row. A `null` entry says only that Anthropic has no status to report for that program, which tells you nothing definite about linking. If Anthropic hasn't enabled programs for your organization, all of the keys are `null`, whatever your customers have done in the portal.